**Where to report a problem with an MCP proposal**

The right place for a problem report on a Model Context Protocol (MCP) Specification Enhancement Proposal (SEP) depends on how far the proposal has come. While it is still in progress, the problem goes on its PR. After the proposal is complete and merged, its text is no longer edited, and a report becomes an issue filed against the MCP specification, which takes precedence wherever the two now differ. The dividing line is Final status, which freezes the SEP as the record of the accepted design.